Silence in the middle of a long run of tool calls leaves a user without news of what the agent is doing. The remedy depends on which model is behind the agent. Requesting regular updates in the prompt addresses the model that only sometimes reports too little, which is Claude Fable 5.2. Deleting instructions that restrain updates, followed by an explicit request for them, addresses the model that tends to report little, which is Claude Fable 5.1.